**Two monitors here. Can I put the diff on my second screen, and will that interrupt Claude?**

You can, and it won't. In the Code tab of Claude Desktop, a pane such as the diff or the terminal can be popped out into a separate window, which lets you work across screens. Claude carries on with its work in the main window during that time.

When you've finished with the separate window, dock the pane back into the main layout. The Code tab's pane layout requires Claude Desktop v1.2581.0 or later, so on an older version you'll need to update before using it.